Ingrid writes tooling for a wind-farm operator. She needs to fetch one repair ticket, see how it changed over time, and store a little structured data from her own system on it.

The Jira Cloud REST API reference in the `jira-api` skill of Anthropic's anthropics/claude-tag-plugins repository covers each need. `GET /rest/api/3/issue/{keyOrId}` reads one issue and takes the parameters `fields`, `expand` and `properties`. Its history comes from `GET /rest/api/3/issue/{keyOrId}/changelog`, which is paged and is an alternative to `expand=changelog`.

Her own data fits entity properties, which are arbitrary JSON attached to an issue. `GET /rest/api/3/issue/{keyOrId}/properties` lists them. A single property is read, written or deleted with GET, PUT or DELETE at `/rest/api/3/issue/{keyOrId}/properties/{key}`.

```
GET /rest/api/3/issue/PROJ-1/changelog
GET /rest/api/3/issue/PROJ-1/properties
```